The privilege inheritance block is a notice in the triage memo that the cease-desist skill of Anthropic's claude-for-legal ip-legal plugin writes on an incoming cease-and-desist letter. Claude is told to insert exactly one version, chosen by the user's role from `## Who's using this` in the plugin config and by the matter type, since privilege depends on who prepared the memo and what it is about. The skill warns that a false "privileged" marking creates a discoverable admission that reads as a concession, and that under-marking a genuinely privileged memo can waive the protection.